A home-brewing app handles two sorts of questions. Some are simple unit conversions, and others ask why a batch tastes sour. The developer keeps adding "keep it short" or "think carefully" to prompts in an attempt to manage how many tokens each answer uses.

The effort parameter on the Claude API is the dedicated control. It governs token usage by trading off response thoroughness against efficiency, so conversions can lean toward efficiency and troubleshooting toward thoroughness.

Effort launched in beta for Claude Opus 4.5 on November 24, 2025. On February 5, 2026 it stopped requiring a beta header and gained support for Claude Opus 4.6. That release also made effort the replacement for `budget_tokens`, the manual thinking setting, for controlling thinking depth on new models. If the app's code still sends a beta header for effort, it can be removed.